Whatever API version the Anthropic SDK sends by default, a Boto3 (AWS SDK for Python) request to Claude on Amazon Bedrock isn't affected by it, because the caller chooses the version. The model ID stays outside the JSON body, while the version goes inside with `max_tokens` and `messages`:

```python
import boto3
import json

bedrock = boto3.client(service_name="bedrock-runtime")
payload = {
    "anthropic_version": "bedrock-2023-05-31",
    "max_tokens": 256,
    "messages": [{"role": "user", "content": "Hello, world"}],
}
response = bedrock.invoke_model(
    body=json.dumps(payload), modelId="global.anthropic.claude-opus-5-6"
)
```

Before calling Claude Opus 5.6, a Covered Model, satisfy its data retention requirement. The body field that sets the version is `anthropic_version`.